**Compaction that starts too late for Claude Haiku 5.5**

Left at its default, threshold compaction waits for 150,000 tokens, while Claude Haiku 5.5's higher Messages API price begins past 100,000 prompt tokens. Requests between those two points are billed at 5 times the rate. Anthropic tested 10,000-token turns with the threshold at 90,000 and saw 70% lower cost per request. The value to change is `trigger`: keep it slightly under 100,000 minus the prompt's biggest jump from one request to the next.